**I've been looking at Pagespool's Video to Text plugin and I think I get it: I hand it a video and it always gives me subtitles along with the transcript. Right? And how do I actually give it the video?**

Subtitles are not automatic. With Pagespool's Video to Text plugin for Claude, you get subtitles only if you ask for them; the standard result is the transcript with times and speakers. If you want subtitles, say so in your request. For supplying the recording, there are two options. You can attach the video itself, or you can give a link to the file.